A ceramics maker has a folder of finished ad designs in QuickDesign and wants two things from her terminal: to get those designs running on Facebook, and to see how her existing ads are doing. One command group in the QuickDesign CLI (`@quickdesign/cli`) covers both jobs.

The group is called Deploy Meta, and its commands all begin with `quickdesign meta`. They wrap the `/api/deploy-meta/*` routes of the QuickDesign service that its documentation calls the BFF. Deploy Meta has two halves. The publish half turns designs into Meta ads, and the analytics half reports on the user's own Meta ad performance.

```bash
npm install -g @quickdesign/cli
quickdesign meta accounts --human                    # first step toward publishing
quickdesign meta radar --account act_X --human       # analytics: creative grades
```

She uses commands such as `meta publish` for the first goal and `meta insights`, `meta report` and `meta radar` for the second.